# How Claude Code auto-fix handles pull request events

Once auto-fix is active on a pull request, Claude Code receives GitHub events for that PR in a cloud session. New review comments and failed CI checks are among them. Claude investigates every event and then takes one of three paths.

The first path is the clear fix. When Claude is confident about the change and it does not clash with instructions given earlier, Claude edits the code, pushes, and describes the work in the session. The second path covers uncertainty: a review comment that can be read in several ways, or one that touches something architecturally significant, makes Claude ask you first. On the third path, taken for duplicates and for events needing no change, Claude records the event in the session and continues.

Because the feature is driven by events, it misses what GitHub does not announce. No webhook fires when the base branch moves ahead and produces a merge conflict, so auto-fix cannot respond to the conflict unprompted. You open the session and ask Claude to rebase.

While resolving review threads, Claude may post replies on GitHub. They go out through your GitHub account and show your username, with a label on each one saying it came from Claude Code. Such a reply can set off comment-triggered automation, including Atlantis, Terraform Cloud, and custom GitHub Actions that run on `issue_comment` events. Review that automation before enabling auto-fix, and consider disabling the feature in repositories where a PR comment can deploy infrastructure or run privileged operations.